# Questions and answers: testing a shader backdrop mod in Claude Code

A shader backdrop is a Claude Code mod that wraps an `Svg` in a `Shader` element, so that GPU code animates the background of the Desktop app's Code tab. The answers use a mod called `glow`.

**Where do the files go?**
Put them in `~/.claude/skills/glow/`, with the shader at `hooks/glow.ts` and the mod's JavaScript at `hooks/register.js`. A mod in `~/.claude/skills/` loads when you start a session.

**Which version matters?**
The Code tab needs Claude Code v2.1.326 or later for `Shader`. The CLI is versioned separately, and one older than v2.1.326 answers validation with `"ui.pointer" is not an event` until you update it.

**Can I check the shader before opening the app?**
Yes, as an optional step with the CLI. Run `claude plugin validate ./glow` in `~/.claude/skills/` and look for `shader hooks/glow.ts: runs on any GPU`. If a line in `glow.ts` is named as an error, correct it.

**What rules must the shader follow?**
It is written in a TypeScript subset that excludes recursion, `while` loops, and imports from other files. Get the type definitions with the CLI and search for `claude-code/shader` to read the full rules and functions.

**Do I restart after each edit?**
No. Saving either file reloads the mod in the session that is running. Send a message if the change hasn't appeared after a few seconds.

**Can two mods show their themes together?**
No, there is one theme per session. If your backdrop is missing from a new local session, turn off other theme-setting mods and begin another session.

**How do I disable it?**
Move the `glow` directory out of `~/.claude/skills/`, then start a new session.